**Annotated commit history: a monorepo adopts Claude API version `2026-10-21`**

**`go: raise toolchain, drop removed names`**
The Anthropic Go SDK release for this API version needs Go 1.25 or later, so the CI image was raised. References to `bedrock.DefaultVersion` and `vertex.DefaultVersion` were deleted because the release no longer has them.

**`java: treat backend credentials as Optional`**
With Java SDK v3, `AnthropicBackend.apiKey()` and `AnthropicBackend.authToken()` return `Optional<String>`. In v2 each was a `String`, `null` if the backend lacked that kind of credential. `BedrockBackend.apiKey()` and `BedrockBackend.awsCredentialsProvider()` moved to `Optional` as well, in line with `apiKey()` on `AwsBackend` and `BedrockMantleBackend`, which were that way already.

**`java: replace remaining null checks`**
Four more getters kept their names and gained an `Optional`: `filename()` and `mimeType()` on `McpResourceFile`, `detail()` on `CredentialSource`, and `body()` on `HttpRequest`.

```java
Optional<String> filename = file.filename();
if (filename.isPresent()) {}
```

The v2 form was `String filename = file.filename();` followed by `if (filename != null) {}`.

**`csharp: retype union discriminators`**
A union class wraps one of several variants and exposes a property that identifies which. C# SDK v12 typed it as `JsonElement`; v13 types it as `ApiEnum<string, T>` with a new per-union enum such as `ContentBlockType`. The commit covers `ContentBlock.Type` and also `BetaMemoryTool20250818Command.Command`, one of the few unions keyed on `Name` or `Command`. Uses of `TextBlock.Type` were left untouched: variant classes still expose a `JsonElement`.

**`csharp: remove unused chat options`**
The `IChatClient` adapters from `AsIChatClient()` ignore `Temperature`, `TopK`, and `TopP` on `ChatOptions` in v13, so the assignments were deleted.